Tokens used against a mistaken tunnel, whether by your install or by its added hosts, get revoked once a Claude Enterprise MCP tunnel's domain or ID is fixed. So does the certificate authority (CA) whose fingerprint matches your install's, except when it is kept because another install there prints the same fingerprint. Tokens still used by that tunnel's own installs stay. An Owner does this on the wrong tunnel's page in claude.ai. Release 3.0.0 or later is required for research preview tunnels.